**I just subscribed to Claude Pro and put a reminder in my calendar to buy it again next month so it doesn't lapse. Is that the right way to handle it?**

You don't need to buy it again. A Claude Pro subscription is set by default to renew automatically at the end of each billing period. If you chose monthly billing it renews when the monthly period ends, and if you chose annual billing it renews when the annual period ends. Automatic renewal is there to keep your access to Pro features uninterrupted.

The case that needs action from you is the opposite one: if you decide not to continue with Pro, you can cancel the paid plan at any time.